# Preserved Thinking Models and the Default Result of a Failed Prefix Check

A thinking block holds Claude's reasoning about the content before it: `system`, `tools`, and every earlier message. That content is the block's *prefix*. When a request sends thinking blocks back to a model with preserved thinking, the platform runs a *prefix check* to confirm that each prefix is unchanged.

Nine models have preserved thinking, and they run the check on the Claude API and some cloud platforms. They fall into two groups according to what a failure does when the request leaves `prefix_mismatch_behavior` unset.

| Default result | Models |
| --- | --- |
| 400 error | Claude Fable 5.2, Claude Mythos 5.2, Claude Mythos 5.1, Claude Opus 5.6, Claude Sonnet 5.6 |
| Possible 400 error | Claude Fable 5.1, Claude Opus 5.5, Claude Sonnet 5.5, Claude Haiku 5.5 |

With the first group, the API rejects the failing request. With the second group, two outcomes are possible. The request may be rejected with a 400 error, or it may go through with no error. In the second outcome, the failing blocks are passed to the model as ordinary input and are billed, and the model builds on reasoning about content that is no longer the same.

The check has a defined scope. It examines blocks that one of these nine models produced, and only on requests sent to one of the nine. Claude Opus 5 is an example of a model outside the set: on the Claude API it doesn't run the check, and blocks it produced aren't covered.

The table doesn't describe the Message Batches API. A batch item with `prefix_mismatch_behavior` unset receives no error when a block fails, and the API can drop the failing blocks.